Every time a colleague updates the team's skill, Mei edits a config file by hand so that her nightly report script looks up the newest revision. She forgets about once a month, and the report describes an old one.

The Claude API's Get Skill Version endpoint removes that chore. Its `version` path parameter is a string that accepts either a version ID or the literal word `latest`, which returns the skill's most recent version. Mei can put `latest` in the path:

```bash
curl https://api.anthropic.com/v1/skills/$SKILL_ID/versions/latest \
    -H 'anthropic-version: 2026-10-21' \
    -H "Authorization: Bearer $ANTHROPIC_API_KEY"
```

When she needs one specific revision, she passes its version ID in the same position. One exception applies: requests that carry the `skills-2025-10-02` beta header address versions by their Unix epoch timestamp instead.